**Do Managed Agents transcripts expire after a while?**

*My mental model is that a Claude Managed Agents session is throwaway: it runs, it ends, and the transcript ages out. Is that right? And where does the product stand on ZDR?*

Nothing ages out of the transcript. In Claude Managed Agents (beta), sessions are stateful resources, and a transcript persists until you delete the session yourself.

As for Zero Data Retention (ZDR), Managed Agents is not currently eligible. There is a single exception: self-hosted Managed Agents under Legacy ZDR. The product is also not currently eligible for coverage under a HIPAA Business Associate Agreement (BAA). Plan on transcripts staying in place until your own code or team removes the sessions that hold them.